**I thought building an "agent" meant scripting every step Claude should take and calling tools in that order. Have I got that right?**

What you're describing is closer to a workflow, a predefined series of calls to Claude. An agent has no predetermined path. You give Claude a set of basic tools and a task, and Claude is expected to formulate its own plan for using those tools to complete it.

When a challenge comes up along the way, Claude creatively works out how to handle it instead of following steps you laid down earlier. So the dividing line is who does the planning: in a workflow you plan the steps ahead of time, and in an agent Claude does. If you can already script the whole sequence, a workflow is the recommended choice.